# How to Fetch a Skill Version from the Claude API with curl

This procedure calls Get Skill Version, the method of the Claude API's beta Skills API that returns a single version of a skill. It targets the Claude API directly at `api.anthropic.com`.

**Step 1: Set three shell variables.** `ANTHROPIC_API_KEY` holds your API key, `SKILL_ID` holds the identifier of the skill, and `VERSION` names the version you want.

**Step 2: Send the request.** The method is GET, and the route has the form `/v1/skills/{skill_id}/versions/{version}`. Both values go into the URL path.

```bash
curl https://api.anthropic.com/v1/skills/$SKILL_ID/versions/$VERSION \
    -H 'anthropic-version: 2026-10-21' \
    -H "Authorization: Bearer $ANTHROPIC_API_KEY"
```

The API key travels as a bearer token in the `Authorization` header, and the `anthropic-version` header is set to `2026-10-21`.

**Step 3: Decide which optional headers you need.** Get Skill Version accepts three, and each one is optional:

- `anthropic-version` takes a string. The command above already sets it.
- `anthropic-beta` takes an array of AnthropicBeta values.
- `anthropic-workspace-id` takes a string.

The command in Step 2 uses only the first of these three. It leaves out `anthropic-beta` and `anthropic-workspace-id`, which is allowed because neither is required by the endpoint's header list.

**Step 4: Check the result.** A successful lookup comes back with HTTP status 200 and a JSON body describing the one skill version that the URL named.